# The Claude Code keyboard after version 2.1.83

Version 2.1.83 of Claude Code (March 25, 2026) revised several interactive keys. The table summarizes them as they stood in that release.

| Key | Action in 2.1.83 |
|---|---|
| `/` in transcript mode (`Ctrl+O`) | Searched the transcript |
| `n` / `N` | Stepped through search matches |
| `Ctrl+X Ctrl+K` | Stopped all background agents |
| `Ctrl+X Ctrl+E` or `Ctrl+G` | Opened the external editor |
| `Ctrl+L` | Cleared the screen and forced a full redraw |
| `Ctrl+U` or double-Esc | Cleared the prompt input |

Two entries relate to readline, the line-editing convention used by many shells. Stopping all background agents had been bound to `Ctrl+F`, which shadowed readline's forward-char command, so it moved to `Ctrl+X Ctrl+K`. The editor alias `Ctrl+X Ctrl+E` is a readline-native binding, and `Ctrl+G` kept working beside it. People who wanted other keys could rebind the `chat:killAgents` and `chat:fastMode` actions in `~/.claude/keybindings.json`.

The redraw on `Ctrl+L` was meant for recovery when Cmd+K left the interface partially blank. It acted on the screen, while `Ctrl+U` and double-Esc acted on typed input.

Pasting changed too. A pasted image inserted an `[Image #N]` chip at the cursor, so a prompt could refer to each image by position. Claude could also reference the on-disk path of a clipboard-pasted image for file operations.

In the VS Code extension, pressing Esc twice had its own role: it opened a keyboard-navigable rewind picker, which `/rewind` opened as well. The extension's spinner also turned red and read "Not responding" after 60 seconds without a backend response.